What output token rate applies to the example workspace `wrkspc_01JwQvzr7rXLA5AGx3HKfFUJ` for the "Claude Opus 5.5" group? Anthropic's sample default workspace response from the Claude Rate Limits API lists just two limiters for that group, `requests_per_minute` and `input_tokens_per_minute`. The workspace stores no override for the third, so it uses the organization's `output_tokens_per_minute`, which is 800000 in the sample organization response. Overrides are set per limiter type, and any type missing from `limits[]` falls back to the organization's value.